**An estimate for the developer, not an invoice**

Hannah is prototyping a service that drafts real estate listings. She wants to know roughly what each draft costs, and her cofounder suggests passing that number straight onto client invoices.

The Claude Agent SDK answers the first need only. Its result message, typed `SDKResultMessage` in TypeScript and `ResultMessage` in Python, includes `total_cost_usd`: the estimated cost of all the `query()` call's steps so far. A step is one request/response cycle. A call that resumes a session also counts the session's earlier spend.

The SDK computes the value locally from a price table bundled at build time, unless a `modelPricing` table is in effect. It can drift from the bill when pricing changes, when the installed version doesn't recognize a model, or when billing rules apply that the client cannot model. Hannah uses it for approximate budgeting and doesn't bill end users or trigger financial decisions from it.